**The `{region}-aiplatform.googleapis.com` host pattern**

`{region}-aiplatform.googleapis.com` is the host template for regional endpoints on Claude Models on Google Cloud (Google managed). The placeholder takes a region value such as `"us-east5"` or `"europe-west1"`, and requests go to that region alone. This type is intended for single-region data residency or strict compliance mandates. It has a model limit: only Claude Sonnet 4.6 and earlier models are served, so anything newer has to use a global or multi-region endpoint.